**The `skills` array of a Managed Agents agent**

`skills` is an array in the example response of Get Agent, the Claude API's beta endpoint `GET /v1/agents/{agent_id}`. Every entry has `skill_id`, `type` and `version`. The example lists one Anthropic skill and one custom skill:

```json
"skills": [
  {"skill_id": "xlsx", "type": "anthropic", "version": "1"},
  {"skill_id": "skill_011CZkZFNu9hAbo3jZPRgTmx", "type": "custom", "version": "2"}
]
```

A skill's `version` is a string, whereas the agent's own top-level `version` is a number.